Cognito Forms, a plugin in the Claude marketplace for creating forms and managing form data, illustrates its use with three examples in its listing. They are setting up a new intake form, checking on pending applications, and retrieving a signed document. For each of these cases, the listing says that "your form data is right there when you need it."